At a mobile app agency, five developers and a nightly build job share one workspace API key. The admin can't tell whose work drives usage, and the key kept working after a contractor left.

Personal keys and service account keys address both problems. They are created in the Claude Console and have been available since August 27, 2026. A personal key acts as the person who created it, and a service account key acts as a service account. Each carries that account's permissions.

Each developer creates a personal key, which stops working when that person leaves the organization. The build job gets a service account key, which stops working once the service account is archived. With keys tied to accounts, organization admins can more easily track usage per account and ensure that key usage is legitimate.

Workspace API keys are still supported as a legacy option.